A developer has inherited an aging internal chatbot that needs replacing, and he dreads working out everything it does before he can turn it off.

Carvana handed that job to the replacement itself. A member of the Pathfinders, Carvana's internal testing group, pointed Claude Tag, Anthropic's AI agent for Slack, at the outgoing chatbot with a single instruction: "Watch all of the answers from that chatbot, which has skills to do the work, and pick up all the things you need to pick up in order to replace it." Claude Tag spent a week or two working through the old bot's output. According to Anthropic's Carvana case study, the team switched over soon after.